Quality scores dropped on a garden-center chatbot after a round of Claude API cost cuts, and the developer is drafting a rollback. The list undoes everything from that round: the lower effort setting, the switch of model and prompt caching.

Caching should come off that list. Cost levers fall into two kinds. Tradeoffs, such as effort and model choice, exchange intelligence for savings, so they are the changes to re-examine when answers get worse. Prompt caching is a free win, meaning that it lowers what the project pays without lowering output quality. Switching it off gives up a saving that never came at the expense of the answers.

Caching is applied among the first levers and stays on permanently; it is not a stopgap for a tight month. The developer leaves it enabled and tests the effort and model changes one at a time.